**Q: When Claude reviews a TRES Cost Basis Roll Forward report, it only covers realized gains, right? Unrealized figures are left out?**

A: Unrealized figures are included. For the Cost Basis Roll Forward report (`COST_BASIS_ROLL_FORWARD`), the playbook of the TRES Finance plugin's `tres-report-analyzer` skill tells Claude to give the total change in unrealized gains across the period, taken from the `raw_data` tab. That tab also supplies the top 5 assets by realized gains, the top 5 by realized losses, and any rows whose check columns are non-zero. From the Summary tab, Claude compares opening and closing total cost basis, reports total realized gains during the period, and says whether the roll-forward balances.